**The plugin lives in our EU subsidiary's linked org, and my admin key was made in a different one. Can that key change who gets the plugin?**

It can't. In the Claude Enterprise Plugins API, the `write:plugins` scope acts only on the organization where its key was created. To set or remove a plugin's installation settings, you need an Enterprise Admin API key created in the organization that holds the plugin, here the subsidiary's.

A group rollout also involves looking up the group's ID with `GET /v1/organizations/rbac_groups`, which needs `read:rbac_groups`. Two arrangements cover both needs. Create one key in the subsidiary's organization and give it both scopes, or create a second key there that you use only for the write steps.